An hourly usage bucket that closed ten minutes ago may show low token counts or none, even though the organization was sending Claude API requests during that hour. The numbers fill in as usage arrives, which usually happens within about 30 minutes of each request's completion and sometimes takes more time. Any recently ended interval is subject to this reporting delay in the Usage and Cost API, Claude Platform's legacy reporting API for Claude Console organizations.